**Project-scope plugins and the workspace trust check**

A project-scope plugin in Claude Code is one that is checked into a repository, so it reaches every collaborator who clones that repository. Its content comes from the repository rather than from you, and Claude Code therefore loads it only after the trust check that also governs project allow rules in `.claude/settings.json`. In practice, you must accept the workspace trust dialog for that folder. Having trusted a parent folder doesn't satisfy the check, and neither does running with `-p`.